Lena has just written code that blends two search rankings for an engineering wiki, and she wants known inputs and answers to check it against.

The reciprocal rank fusion (RRF) example in Claude Academy's course Building with the Claude API works as that check. RRF sums `1 / (k + rank)` over the rankings, and the example sets k = 1. For a search about "INC-2023-Q4-011", the vector index ranks Section 2, Section 7, Section 6, and the BM25 lexical index ranks Section 6, Section 2, Section 7.

- Section 2 (vector rank 1, BM25 rank 2): 1/(1+1) + 1/(1+2) = 0.833
- Section 6 (ranks 3 and 1): 1/(1+3) + 1/(1+1) = 0.75
- Section 7 (ranks 2 and 3): 1/(1+2) + 1/(1+3) = 0.583

Her output should read Section 2, Section 6, Section 7. Section 2 leads because it did well in both indexes.